**The `tool_result` content block**

A `tool_result` block carries the output of a client tool back to Claude through the Claude API. You first run the tool with the `input` from the model's `tool_use` block, then put the `tool_result` in a later `user` message. Its `tool_use_id` must be the `id` of the `tool_use` block it answers, and `content` holds the output. For a `get_stock_price` call whose `id` was `toolu_01D7FLrfh4GYq7yT1ULFeyMV`:

```json
{
  "type": "tool_result",
  "tool_use_id": "toolu_01D7FLrfh4GYq7yT1ULFeyMV",
  "content": "259.75 USD"
}
```